Before a macOS app built on the Zoom Meeting SDK selects its join or start flow, two steps come first: the SDK is initialized at app startup, and then the SDK's auth callback reports success. Registering meeting controllers and activating in-meeting features are placed later, after the join/start selection. The order comes from the macOS Lifecycle Workflow reference of the Zoom plugin, a Claude plugin in the `anthropics/knowledge-work-plugins` GitHub repository.